# Troubleshooting Claude Desktop on 3P with the Enterprise Admin Console

These entries apply to Claude Desktop on third-party (3P) when its configuration is kept in the Enterprise Admin Console on claude.ai. An MDM profile is a mobile device management profile that sets configuration keys on a device.

**The app launches but doesn't connect to the inference provider.**
At every launch, a console-configured app downloads its configuration from `api.anthropic.com`, and it can't connect to the provider until that download succeeds. Before investigating the provider, check that the device can reach `api.anthropic.com`.

**A device followed the console yesterday and ignores it today.**
Look for a recent change to the device's MDM profile. When the profile contains a key that restricts the deployment mode, the app disregards the console. A device that had already moved to the console's configuration drops it at the next launch, so the symptom shows up when the app next starts.

**A setting from the profile stopped applying after the user signed in.**
When signing in moves a device from its profile's configuration to the console's configuration, only a few keys still come from the profile. A setting left unset in the console isn't necessarily filled from the profile. Set the value in the console if the console can set that key.

**The console offers no way to set the key for the organization's name.**
This is expected. Anthropic fills in certain keys from your organization's settings, the name among them, and the console can't set those keys.